The xTiles plugin for Claude lists 24 tools on its Claude marketplace page, and every tool name begins with the prefix `xtiles_`. The names cover nine kinds of object: projects, views, tiles, planners, tasks, workflows, collections, page layouts and users. Examples include `xtiles_list_projects`, `xtiles_get_view_content`, `xtiles_create_tiles_from_markdown_in_view`, `xtiles_get_planner_content`, `xtiles_update_task`, `xtiles_get_workflow`, `xtiles_get_collection_content`, `xtiles_get_page_layout` and `xtiles_search_users`.